Automatic caching is the simplest form of prompt caching on the Claude API. You pass `cache_control: { type: "ephemeral" }` as a top-level parameter of `client.messages.create`, beside `model` and `messages`, and the API caches the last cacheable block of the request. In the TypeScript SDK it looks like this:

```typescript
const response = await client.messages.create({
  model: "claude-opus-5-6",
  max_tokens: 16000,
  cache_control: { type: "ephemeral" },
  system: largeDocumentText,
  messages: [{ role: "user", content: "Summarize the key points" }],
});
```